**I put "use your judgment, don't be so timid" in my Claude Fable 5.2 prompt. It's still asking before trivial steps. What wording works?**

General encouragement to act more freely is too vague for Claude Fable 5.2. Name the routine steps that it can take without approval, one by one. For a coding agent, that might be running the test suite, reading log files, and retrying a failed build, if those are routine in your setup. An explicit list tells the model exactly where no approval is needed. If the list goes in the system prompt, introduce it in new conversations only, since changing `system` on a resumed conversation can produce a 400 error. Your application should still have its own confirmation step for risky or irreversible actions.